**Iterating over a stream response in the Anthropic Java SDK**

Code that iterates directly over a stream response object requires version 3.3.0 or later of the Anthropic Java SDK. The capability was added on 2026-10-23, the same day that version 3.2.0 appeared, so the version number rather than the date identifies the right release. The type that version 3.3.0 made iterable is `StreamResponse`.